**Is watching thread idle events enough to catch a budget pause?**

*My understanding is that each thread in a Claude Managed Agents session reports `budget_reached` once the cap is hit, so I plan to alert on `session.thread_status_idle` alone. Sound?*

That plan has a hole. A thread's last model request can cross the budget cap and finish the thread's turn at the same time. In that case the thread's idle event carries `stop_reason: end_turn`, which looks like an ordinary completion, even though the session still reports `budget_reached`. An alert built on thread events could miss the pause.

Key the alert on the session-level `stop_reason`, which arrives on `session.status_idle`. When that value is `budget_reached`, the session is paused at its cap, whatever an individual thread said.